# Runbook: a Claude message thread returned an empty compaction block

**Scope.** Claude API message threads (append-only conversations that the API stores) using threshold compaction, the beta that summarizes context at a token trigger. Requests carry the `compact_20260112` edit with `pause_after_compaction` set to `true`.

**Symptom.** The response holds a `compaction` block whose `content` is `null`. The API stops at the trigger whether or not it managed to write a summary. `stop_reason` reads `"compaction"`, or `"refusal"` if safeguards blocked the summary, so alerting should key on the presence of the block and never on `stop_reason` alone.

**Do not restart from this block.** The API ignores a `null` block and reports no error, which leaves the new thread with none of the conversation. A request with the `compact-2026-09-04` beta header gets a 400 error in place of that silent loss.

**State of the thread.** Nothing from the request that reached the trigger was stored.

**Recovery options.**

1. Resend the request unchanged. A continue request keeps its `previous_message_id`. The API attempts another summary, and that attempt can fail too, for example when the request has `tools`.
2. Write the summary yourself. This option is ruled out while an async tool call is running, because a thread started from your summary doesn't contain the call and its later results would have no call to answer.
3. Send the full conversation without `thread`. A request in this form accepts `instructions`.

**After a refusal.** The same request might be refused again, so options 2 and 3 are preferred. With an async call still running, option 2 is unavailable, which leaves option 3.